**Q: Do I remove `anthropic-java` from the build once we use one of the cloud platforms, and can the platform library just track whatever version is newest?**

Neither. The Anthropic Java SDK for Claude keeps `anthropic-java` as a dependency, and the artifact for your platform goes beside it at an identical version. The five platform artifacts are:

- `anthropic-java-vertex`
- `anthropic-java-bedrock`
- `anthropic-java-foundry`
- `anthropic-java-aws`, for Claude Platform on AWS
- `anthropic-java-google-cloud` (beta), for Claude Models on Google Cloud (Anthropic managed)

A Gradle build that targets Foundry, for instance, has both lines at `3.24.0`:

```groovy
implementation("com.anthropic:anthropic-java:3.24.0")
implementation("com.anthropic:anthropic-java-foundry:3.24.0")
```

When you change the version of one, change the other to match.